**The bash tool's four added security controls**

The added security controls for the Claude API bash tool (`bash_20250124`) are four measures an application layers on top of isolation, which means running the shell in a container or virtual machine:

- Validation checks each command before it runs, against an allowlist rather than a blocklist.
- Resource limits cap the shell process's CPU, memory and disk.
- Logging records every command and its output for later audit.
- Redaction removes credentials and other secrets from output before Claude receives it.

The application implements all four, because it owns the shell that runs Claude's commands.